Two symptoms appear together in a newsletter-drafting tool that calls the Claude API over raw HTTP. Customer records come back with nothing about restrictions or bans, and filtering the list for banned customers fails with a `400`.

One request header explains both. The records are user profiles, and the absent fields are `enforcement_status` and `enforcement_actions`, which report the actions Anthropic has open against an end customer. When a response has neither field, inspect `anthropic-beta`. The `user-profiles-2026-09-04` beta, like every earlier user profiles beta, omits both fields and causes the `enforcement_status[]` list filter to return a `400`.

The tool's shared HTTP wrapper was sending this:

```
anthropic-beta: user-profiles-2026-09-04
```

The fix is to remove that user profiles beta from the header. Any other betas the tool sends in `anthropic-beta` should stay.